A procurement analyst at a regional bank has been handed a vendor name she does not recognize, and she wants to know what kind of firm it is before a meeting about AI projects. The vendor is UST, the subject of a customer case study on claude.com.

The case study describes UST as a global digital transformation company. It builds and runs technology for four kinds of client: the world's banks, telecoms, healthcare organizations, and manufacturers. Her own employer therefore belongs to a sector that UST serves.

UST works on its clients' hardest problems at the intersection of software and the physical world. The case study names three examples: silicon validation, network operations, and claims processing. For her notes, the analyst can record that UST both builds systems and runs them, and that it is putting Claude to work in these settings.